Adding a `v2` variant to a Claude app eval should be a matter of passing one flag. That holds when the runner already resumes from rep-aware filenames, backs off with jitter, caps each case's wall-clock time, records failures in a sidecar file, asserts which model was served, handles frozen pairwise references, treats `_state.json` as read-only, and gates on harness integrity. The claude-api skill supplies a runner with that full set, ready for its hillclimb loop of iterating over variants, as `runner-scaffold.mjs`.